When Backspace deletes a whole word in Claude Code on a Windows terminal, the thing to change is how the `0x08` byte (`^H`) is read. On Windows, Claude Code reads it as Ctrl+Backspace by default, unless `TERM_PROGRAM` is `mintty` or `TERM` is `cygwin`; on macOS and Linux the default is plain Backspace. To force plain Backspace, set `CLAUDE_CODE_BS_AS_CTRL_BACKSPACE` to `0` before launching. Setting it to `1` forces the Ctrl+Backspace reading in place of the platform default.

```powershell
$env:CLAUDE_CODE_BS_AS_CTRL_BACKSPACE = "0"
claude
```